Code tab sessions in the Claude Desktop app read managed OpenTelemetry settings, meaning the telemetry variables such as `CLAUDE_CODE_ENABLE_TELEMETRY` that administrators configure for all Claude Code users. Where a Code tab session reads them from depends on the session: it uses the managed settings sources that reach that kind of Desktop session.